**First project with Claude! If I upload a photo of a whiteboard sketch to Claude Fable 5.2, can it send a cleaned-up picture back?**

It can take the photo, but the reply won't be a picture. Claude Fable 5.2 accepts two kinds of input, text and images, and produces one kind of output, text.

For your whiteboard case, send the image along with a written instruction and ask for something that can be expressed in text, such as a description of the sketch or a list of the labels on it. If your product has to show the user a new image, that part needs to come from something other than Claude Fable 5.2's response.